**Q: I saw that the Zoom Meeting SDK lets you add your own toolbar buttons, so I figured I can also strip out all of Zoom's built-in ones and start from a blank toolbar. True?**

Not reliably. The Component View UI customization reference in the Zoom plugin for Claude describes this as a forum expectation mismatch. The SDK supports adding custom toolbar buttons, but removing all built-in controls, such as Participants, Audio, Video and Share, is not always supported in Component View, the npm version of the web SDK.

Hiding the controls by overriding Zoom's styles has its own problem. The reference warns that CSS-hacking the Zoom UI is brittle and can break across SDK updates, so a style override that works today may fail after you upgrade.